The setup steps for Amazon Bedrock are the starting point for a company that serves Claude on Amazon Bedrock (bedrock-runtime) and wants to offer Enterprise Frontier Safeguards (EFS) to its customers. EFS lets eligible customers use supported models with their safety data in a bucket held by the company or the customer. On this platform the feature is in beta, runs on the Messages API, and covers three models only: Claude Fable 5.2, Claude Fable 5.1 and Claude Fable 5.